A regional sales manager has client meetings next month in Chicago, Denver and Toronto. He wants one tool in Claude that can both suggest places to eat and reserve tables, and he needs to know which of his stops it would cover.

The Resy plugin on the Claude marketplace addresses this kind of task. According to its listing, Resy makes it easy to discover and book restaurant reservations across the United States. That description covers two jobs, discovery and booking, and it names one geographic area.

His Chicago and Denver dinners fall within the country that the Resy listing names. Toronto is in Canada, and the listing mentions only the United States, so it gives him no basis for counting on the plugin there. For the two American stops, he can start with "Add to Claude" at claude.com/marketplace/plugins/resy.